**Q: Does the Zoom plugin's dashboard example keep a history of incoming webhook events, or only the latest meeting state?**

Both. After a request passes signature verification, the webhook handler in the meeting dashboard example (partner-built/zoom-plugin in anthropics/knowledge-work-plugins) appends the event to that meeting's `events` array. Each entry records the event type, an ISO timestamp and the full payload:

```javascript
meeting.events.push({
  type: event,
  timestamp: new Date().toISOString(),
  data: payload
});
```

The handler then updates the meeting's state according to the event type and finishes with `res.status(200).send()`, an HTTP 200 response. Because the logging step comes before the `switch` on event type, every verified event is recorded.